**I ran `claude --cloud` in a checkout from our GitHub Enterprise Server. Where does the work end up, and how can I see what it's doing?**

The Claude Code cloud session clones the repository from your GitHub Enterprise Server (GHES) instance, does the task, and pushes its changes back to a branch. Look for the result on that branch in GHES.

To follow progress while it runs, open claude.ai/code. For example, after this command you can watch the session there:

```bash
claude --cloud "Add retry logic to the payment webhook handler"
```

Cloud sessions on GHES repositories are available on Team and Enterprise plans, after an Owner has connected the instance to the Claude organization.